An unexpected charge appeared on the Claude API account of a community theater after a volunteer spent a weekend testing ways to make its script-breakdown tool cheaper. The treasurer had assumed that testing was free.

Every run that exercises the model spends real API money. That includes the baseline run, which records cost and quality before any change, and the validation pass for each cost lever, such as prompt caching or lower effort.

There are two ways to keep this spend controlled. In the first, the volunteer states the expected cost of a run and gets the treasurer's explicit approval before starting it, repeating this for each run. In the second, the treasurer approves one measurement budget that covers the baseline and all validation passes. A lever whose possible saving would not repay the runs needed to validate it does not earn a test at all.